**`extract_plan_from_write_tool`**

`extract_plan_from_write_tool` takes the list of content strings captured from a Claude Agent SDK agent's Write tool calls and walks through them in order. Defined in Python in the Claude Cookbook chief of staff notebook (September 2025) for plan-mode output, it returns the first string with a valid `<plan>` block (over 200 characters, checked by `extract_plan_from_xml`) or a length above `min_fallback_length` (default 500).

```python
for content in write_contents:
    plan = extract_plan_from_xml(content)
    if plan:
        return plan, "Write tool capture"
    if content and len(content.strip()) > min_fallback_length:
        return content.strip(), "Write tool capture (no XML tags)"
return None, None
```